Following SSO (single sign-on) sign-ins through the Claude Compliance API means looking at three events in `GET /v1/compliance/activities`: the start of a flow, a success and a failure. A failed attempt is logged as `sso_login_failed`, a successful sign-in as `sso_login_succeeded`, and a user starting the flow as `sso_login_initiated`. All three can name the identity provider connection involved through `idp_connection_id`, though that field may be null or missing.